`sepDestination` is the breakdown that the Common Room roi-attribution skill uses to discover which destination names a workspace has in use. It queries `actions` by `["sepDestination"]` with this filter:

```
repMetrics: ["recordsAddedToSep"]
```

Names of the form `addTo…Sequence` are sequences. Names like `exportTo…` and `create…Prospect` are CRM or record creation, which is often sent alongside the sequence. Unless the user says otherwise, the skill counts sequences only.